**`scim_user_created`, `scim_user_updated`, `scim_user_deleted`**

`scim_user_created` is the Claude Compliance API activity type for a SCIM user being provisioned. `scim_user_updated` records that a SCIM user was updated, and `scim_user_deleted` records that one was deleted. Each of the three is a valid value for the `activity_types[]` filter of `GET /v1/compliance/activities`, the endpoint that lists compliance activities for the authenticated tenant.

```
GET /v1/compliance/activities?activity_types[]=scim_user_created
```